**Progressive disclosure, first level: skill frontmatter**

Progressive disclosure in Claude skills begins with the frontmatter metadata, the YAML header of SKILL.md that includes `name` and `description`. Anthropic's "The Complete Guide to Building Skills for Claude" identifies it as the first level and quotes Anthropic's engineering blog: "This metadata...provides just enough information for Claude to know when each skill should be used without loading all of it into context."